An accounting-software firm wrote its own linter to guess whether Claude Enterprise will accept a folder of plugins. The guesses are often wrong, and the real problems surface only after an admin connects the repository.

The Plugins API reports what a synchronization would do, through two endpoints:

- `POST /v1/organizations/plugin_marketplaces/validate_repository` reads a public GitHub repository.
- `POST /v1/organizations/plugin_marketplaces/validate_archive` reads an uploaded `.zip` of the marketplace directory, and is the one to use for private repositories or other hosts.

```python
client = anthropic.Anthropic()

report = client.organization.plugin_marketplaces.validate_repository(
    repository_url="https://github.com/example-org/claude-plugins",
)
print(report.valid)
```

The report has the same form either way. It says whether `marketplace.json` is well-formed, which plugins would be skipped and why, and which carry warnings. Running this Python call has no side effects: nothing gets connected or stored, and the Activity Feed records nothing.